Lukas inherited his team's Claude Code settings and found an end-of-session logging script that hasn't written a line since everyone upgraded. The script runs fine by hand. Its entry looks like this:

```json
{
  "hooks": {
    "SessionEnd": [
      {
        "matcher": "bypass_permissions_disabled",
        "hooks": [
          { "type": "command", "command": "./log-exit.sh" }
        ]
      }
    ]
  }
}
```

The matcher is the problem. A `SessionEnd` hook runs when a session ends, and its matcher filters on the exit reason. The reason `bypass_permissions_disabled` was removed in Claude Code v2.1.234, and Claude Code doesn't send it, so this entry waits for a value that never arrives. Lukas should drop it from his `SessionEnd` matchers. The reasons that remain are `clear`, `resume`, `logout`, `prompt_input_exit` and `other`; if the log is still wanted, he can match on whichever of those fits.